# Choosing an activity endpoint in the Claude platform's beta organization Analytics API

The beta organization Analytics API on the Claude platform separates organization-wide summaries from detailed activity lists. Choosing an endpoint depends on the time span and on the unit being measured.

**The whole organization over a period.** Get Activity Summaries returns organization-wide activity summaries and covers a date range.

```
GET /v1/organizations/analytics/summaries
```

**Individual members on one day.** List User Activity returns per-user activity for a given day and uses cursor-based pagination. The type that names a dimension for grouping user activity, `BetaAnalyticsUserGroupBy`, has a single value, `"rbac_group_id"`.

```
GET /v1/organizations/analytics/users
```

**Projects on one day.** Two endpoints apply here, and both return per-project activity for a given day with cursor-based pagination. Get Chat Project Usage has `apps/chat` in its path, and Get Project Usage has the shorter path.

```
GET /v1/organizations/analytics/apps/chat/projects
GET /v1/organizations/analytics/projects
```

**Artifacts created on one day.** Get Artifact Activity returns artifact-creation activity for a given day, broken out by MIME type.

```
GET /v1/organizations/analytics/artifacts
```

Of these five endpoints, only the summaries endpoint is described in terms of a date range. An administrator who wants a month-long view of overall activity therefore starts with `summaries`. One who wants to see which members were active, which projects had activity, or which artifact types were created on a particular day picks `users`, one of the two project paths, or `artifacts`.